Claude Fable 5.1, Claude Mythos 5.1, Claude Opus 5.6, and Claude Opus 5.5 are the four models from which a move to Claude Fable 5.2 changes nothing about the `thinking` and `tool_choice` rules of the Messages API. Claude Fable 5.2 keeps adaptive thinking always on and doesn't support forced tool use, which is `tool_choice` of type `any` or `tool`. For code arriving from these four models, neither rule is a change.